`thinking.adaptive.budget_tokens: Extra inputs are not permitted` is the Claude API's reply to a request that pairs adaptive thinking with a token budget. Adaptive thinking has no budget, so `budget_tokens` counts as an extra input and the request is rejected with a 400 `invalid_request_error`. Delete `budget_tokens` from `thinking`, then set effort, which you raise for requests that need more reasoning and lower for those that don't.